A wedding-planning service let its agent manage itself: code in the agent's cloud sandbox starts a new session for each vendor and saves the vendor logins as vault credentials. The developer wonders whether this pattern is still safe to build on.

It falls under the Claude API restrictions for sandboxes with `limited` networking in Claude Managed Agents (beta, header `managed-agents-2026-04-01`). When sandbox code can reach `api.anthropic.com` and calls the API, the restrictions matter in cases such as these:

- using a key or token from another Claude organization
- creating or updating agents, sessions, environments, or deployments
- saving vault credentials or changing memory stores with API calls
- redeeming a fallback credit
- running a self-hosted worker inside the sandbox

These are examples rather than a full list. The wedding service matches two of them, session creation and vault credentials, so the developer should move those calls out of the sandbox.